**Aren't these two Claude Tag errors the same thing?**

*I've seen "This workspace is connected to a different Claude organization" and "Already connected to a different organization." I figured one was just a shorter version of the other.*

They are separate errors that occur at different moments. "This workspace is connected to a different Claude organization" comes up when a person selects **Connect Claude account** and signs in with an account from an organization other than the one the Slack workspace is paired with. The fix is to sign in with an account from the paired organization.

"Already connected to a different organization" belongs to setup: you paste a workspace pairing code on the setup page and the console rejects it, because the workspace is already paired with another Claude organization.